An office manager at an architecture firm wrote step-by-step notes for colleagues on using a pre-release Claude feature. A few weeks later, a colleague complains that the steps no longer line up with what appears on screen, and the manager suspects a mistake in the notes.

The notes may have been right when written. When a Claude feature is labeled beta or research preview, meaning it is not yet generally available, its experience may change. Anthropic iterates on these features according to how they are used and what it hears from the people using them. The manager should check the notes against the feature as it now works, update them, and mark them as covering a beta or research preview feature so that colleagues know to expect further changes.